To run generative search from Claude against Seismic, Claude needs a connection to Seismic MCP. The Claude marketplace lists a plugin for that purpose under the name Seismic. Someone looking for it will find the marketplace page at claude.com/marketplace/plugins/seismic, where the description refers to it by a longer name, the Seismic MCP Connector for Claude.